**What are the MIP labels I'm seeing in the Compliance API, and where else can I fetch them?**

MIP labels are Microsoft Purview sensitivity labels. On December 9, 2026, the Compliance API Activity Feed began showing them for files that members upload to a chat or to a project.

Two other places can supply them: the file metadata endpoint and the chat messages endpoints became able to return the labels of files in chats on the same date. Note the difference in coverage. The Activity Feed covers uploads to chats and projects, while the endpoint support was announced for files in chats.

Labels were in beta, for Claude Enterprise organizations.